**My file-review agent on `claude-opus-5-6` parallelizes sometimes, not enough. Is there a more forceful instruction than a one-liner?**

Yes. Claude 4 and later models make parallel tool calls by default when a request benefits from multiple tools, but default prompting can fall short. A stronger block, wrapped in `<use_parallel_tool_calls>` tags, tells Claude to prioritize parallel calls and to invoke all relevant tools at once for independent operations. Add it to your system prompt in the Messages API:

```text
<use_parallel_tool_calls>
For maximum efficiency, whenever you perform multiple independent operations, invoke all relevant tools simultaneously rather than sequentially. Prioritize calling tools in parallel whenever possible. For example, when reading 3 files, run 3 tool calls in parallel to read all 3 files into context at the same time. When running multiple read-only commands like `ls` or `list_dir`, always run all of the commands in parallel. Err on the side of maximizing parallel tool calls rather than running too many tools sequentially.
</use_parallel_tool_calls>
```

Also confirm that each turn's tool results share one user message.